**Restricting a bundle's secret to invoice paths**

Listing `billing.example.com` in `allowed_hosts` decides which host receives a Claude Tag credential, the secret Claude uses without seeing it. When Claude should use that credential only for part of the host, such as paths under `/v1/invoices/`, one more field narrows it:

```json
"allowed_hosts": ["billing.example.com"],
"path_prefixes": ["/v1/invoices/"]
```

The narrowing field is `path_prefixes`, included when adding the credential to a bundle through the Claude Tag API, which is in beta for organizations on a Claude Enterprise plan.